Clearing out an Amazon S3 bucket too early loses data with no warning from Anthropic when the bucket serves as customer-owned storage for Enterprise Frontier Safeguards (EFS, in beta) on Claude Platform. The safe course before deleting its storage destination is to wait. Once the retention period for the last data sent has ended and a few more days have passed, most objects are gone by themselves. The condition to reach is an empty `slab/` and an empty `media/`, at the bucket's top level and also under `safeguards-data/`.